A junior developer at a logistics firm is writing a helper function that fetches the people on the routing team. She has sketched the URL but is unsure how to tell the Claude API which team she means, and she wonders whether that belongs in a header or in a query string.

It belongs in the URL path. The List Workspace Members endpoint of the Claude API has exactly one path parameter, `workspace_id`, a string holding the ID of the Workspace whose members are listed. It sits between `workspaces/` and `/members`:

```bash
curl https://api.anthropic.com/v1/organizations/workspaces/wrkspc_01AbCdEfGhJkLmNpQrStUvWx/members \
    -H 'anthropic-version: 2026-10-21' \
    -H "Authorization: Bearer $ANTHROPIC_API_KEY"
```

Here `wrkspc_01AbCdEfGhJkLmNpQrStUvWx` is a sample ID. Her helper function should accept the routing team's Workspace ID as a string argument and insert it at that position.